**Reaching a workspace's member limit on the Claude platform**

When a workspace has as many members as the limit that Anthropic set for it allows, the Claude platform's Workspaces API reports the condition with an HTTP 400 response. The limit in question is one that Anthropic set for that particular workspace. Callers can recognize the case by its details type, `WorkspaceMemberLimitExceededErrorDetails`, and by the error code `workspace_member_limit_exceeded`.